SDK and `ant` CLI users express a project tag filter as a nested structure: the outer name `claude_project`, then the tag key, then its values, as in `{"claude_project": {"cost_code": ["CC-4410"]}}`. Java and PHP write the outer name as `claudeProject`, while C# and Go write `ClaudeProject`. Nesting doesn't hide anything from request logs, because the filter's keys and values end up in the URL. In the Usage and Cost Analytics API (beta header `analytics-usage-cost-2026-08-24`), this structure goes in `tags`, which is `Tags` for C# and Go and `--tags` on the CLI.